Next year's budget at a farm-supply cooperative multiplies the ordering agent's current spend by the price cut on the newer small model. The developer who runs the agent doubts the arithmetic.

Per-token price and workload cost move by different amounts. From Claude Haiku 4.5 to Claude Haiku 5.5, token prices fell by up to 90%. The token cost of Anthropic's 79 Claude Managed Agents tasks, run October 7, 2026, fell by about 75%. The gap arose because about 5% of Claude Haiku 5.5's requests had prompts over 100,000 tokens, which pay higher long context prices, and those carried 73% of its cost. These figures use list prices with 5-minute prompt caching and exclude session runtime.

The cooperative gets a usable number by running its own orders on both models and comparing cost per completed task, with session runtime accounted for separately.